After running a tool that Claude Opus 5.6 called, an application sends a follow-up request, and that request has to contain whatever thinking accompanied the call. Filtering the previous reply down to text or tool calls would drop those blocks. The simple approach in Python is to add `{"role": "assistant", "content": response.content}` to `messages` without editing it, placed before the `user` message with the tool result. The Claude API calls this preserving thinking blocks, and it is required for the last assistant message.